**Telling leftover numbers from a live problem**

A metric measured over a trailing window can stay elevated after its cause has passed. The invented checkout log `weather-week.md` in Anthropic's anthropics/oncall-kit repository shows this on Wednesday at 09:40: decline-rate p90 is still up from Tuesday's spike, yet every current-health signal is green. The weather routine limits its mood rating to `partly_cloudy` and tells the channel that the elevated numbers are backlog rather than live, a post caused by gate 6 firing on a flag change. That flag, `backlog_discount_applied=true`, marks the backlog discount.